Before every call, a Python wrapper in an aquarium-shop care-sheet generator rewrites the outgoing JSON to insert the shop's identifier. Hiroshi would like to delete the wrapper. The service uses Claude in Amazon Bedrock (`bedrock-mantle`).

That identifier is a user profile ID, which attributes the request to an end customer, and Amazon Bedrock expects it as a top-level `user_profile_id` field in the request body. The latest `bedrock-mantle` SDK client writes it there when it is passed as an argument:

```python
from anthropic import AnthropicBedrockMantle

client = AnthropicBedrockMantle(aws_region="us-east-1")

message = client.messages.create(
    model="anthropic.claude-opus-5-5",
    max_tokens=1024,
    messages=[{"role": "user", "content": "Hello, Claude"}],
    user_profile_id="uprof_011CZkZCu8hGbp5mYRQgUmz9",
)

print(message)
```

With the latest version installed, the wrapper can go. The AWS account sending the ID must already be linked to the Anthropic organization that creates the user profiles. The SDK client for the Claude API isn't a replacement, since it sends the ID in a header that Bedrock doesn't read.